Overnight, a city museum runs its exhibit captions through Claude API batch processing to get audio-guide scripts. The morning report counts zero failures, yet a few exhibits have no script at all.

The likely cause is refusals, meaning requests that Claude declined. In a batch, a refused request carries the result type `succeeded`. It is not reported as an error, so a report that counts only errors never sees it.

The museum's developer should add a second check to the results step:

1. Go through every result whose type is `succeeded`.
2. Read its `stop_reason`.
3. Collect the requests where the value is `refusal`.
4. Send those requests again.

A `succeeded` type alone does not tell the developer that a script was written, and `stop_reason` is the field that separates answers from refusals.